The plan for a measured latency search on a Claude API workload states what will run, in what order, how long it takes, the price as a range, and what the user will have at the end. It takes in every lever (latency change) that fits the workload's shape, any lever the user named, and any newer lever. Levers left out are listed a line each, with the reason beside the lever.